Hana's prompt summarizes meeting notes, and the summaries keep missing the style she wants. She has rewritten the instructions five times. Showing a few samples has crossed her mind, but she has no believable notes to build them from.

The Claude Cookbook notebook "Generate synthetic test data for your prompt template" (August 16, 2024), which runs on `claude-sonnet-5-5` through the Claude API in Python, addresses both points. It says that giving Claude examples is perhaps the best way to improve its performance. Supplying such examples is what it calls multishot examples. It also says that generating realistic inputs is half the battle in getting ideal input/output pairs.

Hana marks the notes as a placeholder in double curly braces, such as `{{meeting_notes}}`, and uses the notebook to generate realistic notes. She then pairs each one with an ideal summary to complete the example.